# Decision guide: when to set M5_BUDDY_DIR for the m5-onboard skill

The m5-onboard skill from the cwc-makers plugin installs a MicroPython app bundle onto M5Stack devices with its `install_apps.py` script. The shorthand `--src buddy` tells the script to locate that bundle, and it tries four candidates in a fixed order:

1. `$M5_BUDDY_DIR`, if the variable is set.
2. The `buddy/device/` directory inside the repo.
3. `~/Downloads/m5stack/buddy/device`.
4. `~/Desktop/m5stack/buddy/device`.

**The bundle is the one in the clone.** Leave the variable unset. Most installs resolve at the second candidate.

**The clone sits in an unusual folder.** No setting is needed here either. The script computes `os.path.realpath(__file__)` and walks up from `install_apps.py` to reach `buddy/device/`, a method that works for any clone location.

**The skill is installed through a symlink.** Symlinked installs at `~/.claude/skills/m5-onboard/` are covered by the same lookup, so the variable can stay unset.

**The bundle is a fork or a customized copy outside the clone.** This is the unusual case that `M5_BUDDY_DIR` exists for. On Unix, set it with:

```bash
export M5_BUDDY_DIR=/path/to/buddy/device
```

In PowerShell the form is:

```powershell
$env:M5_BUDDY_DIR="C:\path\to\buddy\device"
```

The variable is an explicit override and always wins. While it is set, `--src buddy` uses the directory it names even when the repo's `buddy/device/` is present, and the Downloads and Desktop paths come into play only after both earlier candidates.